One person can hold three categories of OAuth token, and a sign-out treats each differently. A token tied to the account itself can't be ended this way, no matter who sends the call. A token tied to a second organization keeps working until that organization repeats the call with its own key, passing the identical member `id`. Only a token issued for the calling organization stops with the first call. These rules govern `POST /v1/organizations/users/{user_id}/sign_out`, the Admin API's beta member sign-out for Claude Enterprise organizations.